**Why large migrations suit AI agents**

Porting a production codebase to a new language was a multi-year endeavor until recently. Anthropic's July 16, 2026 article "How Anthropic runs large-scale code migrations with Claude Code" explains why it regards the job as a particularly effective use of its advanced models.

Part of the explanation concerns the models. At publication, Anthropic called Claude Fable 5 its most capable generally available model, and it said Fable and Claude Opus 4.8 are particularly good at delegating, directing, and verifying parallel workstreams with subagents while finding multiple paths toward stated goals. The developers behind its two main examples, Jarred Sumner and Mike Krieger, both used Fable for key steps, particularly in an advisory pattern that drew on multiple model classes to optimize token consumption.

The rest concerns the shape of the work. A migration divides into thousands of independent units, such as files and crates, so agents can work simultaneously. The old code acts as a clear specification. Many large codebases include a test suite, which gives agents an objective, built-in referee. Each failed compile or test run becomes the next item for an agent to fix, so the queue writes itself.

Consistency comes from how the process is built. Reviewers cite the rule behind every finding, which turns a violation into a queue item where it might otherwise have become a quiet divergence. An agent that hits an edge case produces a fix, and that fix becomes a rule for every later agent. This handling of edge cases fits the core insight of Anthropic's six-step process: the thing to fix is the process, or loop, that produced the code, and not the code itself.